Some tasks come with explicit criteria, such as a migration plan that has to cover a checklist of points. For these, the Claude Managed Agents beta can have a grader evaluate the agent's work against a rubric while the agent iterates. Evaluation shows up in `span.outcome_evaluation_*` events. The feature is called an outcome, and you start one by sending `user.define_outcome`.